Consider a batch with a click that opens a tab, followed by `list_tabs`. The click's result reports the new tab, since the change happened during that call. The `list_tabs` result then repeats an identical inventory, and that repetition is required: no successful `new_tab`, `switch_tab`, `close_tab` or `list_tabs` result may rely on an earlier report from the same turn. In the Claude API's browser use tool (`browser_toolset_20260801`), both reports are `browser_state` blocks.